An engineering manager's request for sprint analysis leads to the creation of a pipeline that pulls data from Linear and GitHub, processes that data, and returns results. LaunchNotes CEO Tyler Davis used this example to show how his company's product works as an ETL (extract, transform, load) platform in which Claude manages the data pipelines. The product he was describing, in Anthropic's case study on LaunchNotes, is Graph.